**The one-origin and HTTPS rules for connector sign-in**

The one-origin rule applies to the OAuth metadata of a connector (a remote MCP server) in the Claude for M365 add-ins on Bedrock, Vertex AI, Foundry, or an LLM gateway. It requires `issuer`, `authorization_endpoint`, `token_endpoint`, and `registration_endpoint` to share the authorization server's scheme, host, and port. If the MCP server serves the metadata itself, that origin is the MCP server's own. Metadata that sends any of the four elsewhere is refused, and the authorization server has to use `https`.